Counting calls per minute is how a recruiter-outreach tool tries to stay inside its company's reserved Claude API allowance. The count barely changes all day, yet calls carrying long résumés sometimes receive ordinary handling.

The tool is tracking the wrong unit. Priority Tier, the tier whose requests the API prioritizes over all others, has capacity measured in input tokens per minute and output tokens per minute. Anthropic assigns a request to Priority Tier when the organization has sufficient capacity in these measures; otherwise the request proceeds at standard tier. A few long résumés can drain the input side, and lengthy outreach emails can drain the output side, so the developer should watch both token figures.

Priority Tier serves only organizations with an existing commitment, through their contract end date. Service tiers are legacy.